Given a datetime tool, Claude on Amazon Bedrock calls it when asked "What time is it?" but replies to "What is 1+1?" without any tool call. The application does not have to sort these questions beforehand or branch on their content. Both go through identical code, which runs tools only when the response's stop reason, the value saying why Claude stopped, is "tool_use". That automatic adaptation comes from building the conversation loop around the stop reason.